**`.claude/agents/` and the Claude Agent SDK**

`.claude/agents/` directories hold subagents written as markdown files. For Claude Agent SDK applications this is the alternative to the recommended approach of defining subagents in code through the `agents` parameter of `query()` options. Both kinds of definition can exist together. If a file-based agent and a programmatic agent have the same name, the programmatic one takes precedence.